**Where does `rbac_group_id` come from, and do I need a second key to look it up?**

I'm automating per-group Claude Code managed settings. I know our groups by name only, and I assumed I'd juggle one key for reading groups and another for writing settings.

**Answer:** The `rbac_group_id` in `POST /v1/organizations/claude_code/managed_settings/rbac_groups/{rbac_group_id}` is the group's ID, a string that starts with `rbac_group_`, such as `rbac_group_012rppKaSVsmTo6NqRDXQXNF`. You obtain it from the RBAC Groups API. Two keys aren't needed: `read:rbac_groups` and `write:claude_code_managed_settings` can sit on the same key, so one script can look up the ID and then write. The write takes an organization-level Admin API key and is part of the Claude Code Managed Settings API, in beta for Claude Enterprise organizations only.